A cloud administrator at a game studio has reviewed how accounts are synced to Claude, but she cannot tell which address the login itself passes along. Her sign-in app in Microsoft Entra ID is an OIDC app, and she has been searching under Enterprise applications.

For Claude OIDC apps only, the place to look is App registrations. She opens the Entra Admin Center, goes to App registrations, finds the Claude OIDC app, clicks "Token configuration," and checks the `email` optional claim. Then she cross-references it with the SCIM attribute mapping to confirm whether they match, because Claude links single sign-on logins to provisioned seats by exact email string.

If `email` is not configured as an optional claim, she adds it under Token configuration. This check is for Claude Enterprise plans and Console organizations that use SCIM provisioning; Team plans don't have SCIM.